**Q: Our dashboard shows token counts jumping after we moved to Claude Opus 4.8, though our text hasn't changed. Does that mean the upgrade costs us more?**

The token count alone can't tell you. On Claude 4.7 and later models, the same text costs about 30% more tokens than on earlier models. Any per-token comparison between an older model and a 4.7-or-later model therefore makes the newer one look more expensive by construction.

Switch the dashboard's metric to cost per solved task: total spend, failed attempts included, divided by the number of tasks solved. That figure reflects both the cost of each attempt and how often attempts succeed, and it is the right basis for comparing the two models on your workload.